# How to look up a Zoom OAuth error code with the Zoom plugin

The Zoom plugin is a partner-built Claude plugin for planning, building, and debugging Zoom integrations. It lives under `partner-built/zoom-plugin` in Anthropic's `knowledge-work-plugins` repository on GitHub, and its OAuth skill includes a short troubleshooting page called "Token Issues". These steps show how to get from an error number to its explanation.

1. **Note the number in the failure.** When a Zoom authorization or token step fails with a numeric code, write the code down exactly.

2. **Compare it with the common range.** The Token Issues page, at `skills/oauth/troubleshooting/token-issues.md`, gives the range in one line: "Common OAuth error codes: 4700-4741". A code such as 4700 or 4741, or one between them, sits inside that range. The page calls these codes common and does not claim that they are the only ones.

3. **Open the error reference.** The Token Issues page does not explain individual codes. It links to `../references/oauth-errors.md`, which is the `references/oauth-errors.md` file of the same OAuth skill, and calls that file the complete error reference. Details on a specific error are found there.

4. **Use a slash workflow for the wider problem.** The plugin implements explicit slash workflows as skills under `skills/`. The `/debug-zoom` workflow triages a broken Zoom integration, and `/setup-zoom-oauth` chooses the auth model, scopes, and redirect flow for a Zoom app.